The customer's bucket and key become a setup task in Enterprise Frontier Safeguards (EFS) onboarding only for certain customers: those who hold their own key and bucket. The platform onboarding the customer sets them up. In the order of work, this comes next after step 3 of the standard flow, which is waiting for Anthropic's approval of the customer's user profile.